Dmitri's webinar page already shows video, and now the events team wants text messages, a saved recording and live captions. He searches the media stream object for those methods and finds nothing.

He is looking in the wrong place. In the Zoom Video SDK for Web, features outside media belong to dedicated feature clients, each fetched from the main `client`. The singleton hierarchy guide in the Zoom plugin, found in Anthropic's knowledge-work-plugins repository, gives these paths:

```javascript
client.getChatClient().send(message)
client.getRecordingClient().startCloudRecording()
client.getLiveTranscriptionClient().startLiveTranscription()
client.getCommandClient().send(text)
```

The chat client sends a chat message, the recording client starts a cloud recording, and the live transcription client starts transcription. The command client sends a command as text. Both the chat and command clients have a method named `send`, so he has to pick the right client for each.